**Client-provided execution tools and where they run**

Client-provided execution tools are tools that a developer supplies in a Claude API request and that run code themselves, for instance a Bash tool or a custom REPL. They execute in an environment under the developer's control. The code execution tool is located elsewhere, in Anthropic's sandboxed container. When a request offers both kinds, two separate environments exist, and no variables, files or state persist from one to the other.